**Logging what an edit removed and added**

To keep a history of Claude's file edits in the code execution tool's sandbox, an application can store what the Claude API already returns for each replacement. The change comes back in diff format: turning `"debug": true` into `"debug": false` gives one string prefixed with `-` and one prefixed with `+` in the `lines` array. Alongside it are `old_start`, `old_lines`, `new_start` and `new_lines`. These fields belong to the result type `text_editor_code_execution_str_replace_result`.